Every Sunday, Tomasz, a warehouse supervisor, opens a new chat in Claude for Android to review his week of sleep. Each time he finds himself explaining again that he works nights and has slept badly since spring.

The repetition comes from a default: Claude doesn't save health information to memory, the feature that builds on context from earlier conversations. If Tomasz turns on the setting named **Include sensitive topics in memory**, Claude may remember health-related context from his conversations. With the setting left off, health information isn't saved to memory.

His sleep figures come from Health Connect, Android's central platform for health and fitness data, which Claude reads with his permission. That health access is in beta on Pro, Max, and Ultra plans only, requires Android 14 or later, and is limited to users in the US.